**Right way to extract Claude's answer when reasoning is included?**

*Beginner question. My helper function grabs the first item of the response content. A teammate says that's fragile now that we use thinking. What should it do?*

Your teammate is right. A Claude API response that includes thinking starts with a `thinking` block, so `content[0]` has no `text` field and code that reads it as the answer fails. Choose blocks by their `type` and take the answer from the `text` blocks. In Python:

```python
answer = "".join(
    block.text for block in response.content if block.type == "text"
)
```

Switching to a different fixed index isn't reliable either, because some responses have no thinking block at all. Filtering on `type` handles both cases.